**Q: Cache misses keep showing up on requests that I expected to hit the Claude API's prompt cache. I'm diffing payloads by hand to work out why. Is there something built for this?**

Yes, the feature is called cache diagnostics. Its job is to help you find out why a particular Claude API request missed the prompt cache, so look at it before you spend more time comparing request bodies yourself. The instructions are at `https://platform.claude.com/docs/en/build-with-claude/cache-diagnostics.md`. That page also tells you about any beta header that cache diagnostics needs, so check that point before you change your request code. Because the URL ends in `.md`, it returns Markdown when you fetch it with `curl` or a web fetch tool.